**`plugins` (TypeScript Agent SDK)**

`plugins` is a property of the `Options` object for `query()` in the TypeScript Agent SDK. It loads custom plugins from local paths. The value is an array whose elements have the type `SdkPluginConfig`, and the default is the empty array `[]`. In this example, `myPlugin` is an `SdkPluginConfig` that the application has defined.

```typescript
const options = { plugins: [myPlugin] };
```